**Hi all! Some of our scripts use an API key for Claude Platform on AWS and some use a named AWS profile. We're rewriting them from Python into other languages. What are those two settings called?**

Python's `api_key` and `aws_profile` translate as follows:

- **TypeScript and PHP:** `apiKey` and `awsProfile`
- **Go:** `APIKey` and `AWSProfile`
- **Java:** `.apiKey()` and `.awsProfile()`
- **C#:** `AwsClientOptions.ApiKey` and `AwsClientOptions.AwsProfile`
- **Rust:** `Auth::ApiKey` and `Auth::Profile`

The meaning stays the same in every SDK. The API key option makes the Claude Platform on AWS client send an `Authorization: Bearer` header, and the profile option makes it sign with AWS SigV4 using that named profile. In the client's credential order, the API key option comes first and the profile option third, after an explicit access and secret key pair.